Every skill listed by the public beta Anthropic Terraform provider carries a label meant for people to read, even when its creator omitted one, because the value then comes from the SKILL.md frontmatter `name`. The label fits on a single line and runs to at most 255 characters. Two skills can share it, since uniqueness is not guaranteed. In the `anthropic_beta_skills` data source, this label is `display_name`.

```hcl
data "anthropic_beta_skills" "listing" {}

output "label_by_id" {
  value = { for s in data.anthropic_beta_skills.listing.items : s.id => s.display_name }
}
```